**Getting access before connecting a private MCP server**

A developer who wants to attach a privately hosted MCP server to an agent on Claude Platform has to ask for access first, because the feature that does this has research preview status. The request form is at https://claude.com/form/mcp-tunnels, and the feature it unlocks is MCP tunnels. Anyone working in Claude Enterprise has a different starting point: a separate set of MCP tunnels documentation written for that product.